`reason_code` and `evaluation.type` on a Claude Managed Agents tool-use event may hold values that your client does not know. The type names the permission policy that produced the outcome, with `always_allow`, `always_ask` and `auto` as known values. The reason code accompanies `ask` and `deny` outcomes under `auto`, with `high_risk` and `indeterminate` as known values. Write the client to tolerate anything else in either field, for instance with a default branch that does not raise an error.